**Where (0, 0) sits once an image is rounded up to multiples of 28**

An 800x600 screenshot sent through the Claude API is extended to 812x616, because Claude fills every image out to a multiple of 28 pixels. A checkbox located at (40, 25) before that step is still at (40, 25) afterward, since the new columns appear on the right and the new rows at the bottom. Resizing is different: if an oversized image was downscaled, positions refer to the downscaled version. In both cases, boxes, click points and UI element positions count from a top-left origin that padding never moves.